**Throughput on a fixed fleet of Claude Code self-hosted runners**

A fixed fleet has no on-demand orchestrator series to query, so the throughput method depends on how long runners live. One-shot runners (`--capacity 1`, `--drain-grace-sec 0`) exit moments after their only session, and their series disappear with them; use the queued-sessions count for those. Where `--drain-grace-sec` is above `0` and runners outlast their sessions, take the five-minute rate of session starts across the fleet:

```text
sum(rate(claude_code_self_hosted_runner_sessions_started_total[5m]))
```

This applies to Claude Code self-hosted environments, available to Team and Enterprise plans as a public beta.